Helena's company runs an MCP server with so many instruction packages that its catalog shows only a small selection. A colleague sends her the address of one that is missing from the selection, and she wonders whether her host can still check its files properly.

It can, under the MCP Skills Extension (SEP-2640, created 2026-04-23). A server with a large, generated or unenumerable catalog of Agent Skills MAY return an empty or partial `skills/list` result. It MUST nevertheless answer `skills/get` for every skill it serves, listed or not.

The URI of the skill's `SKILL.md` is already enough to read the skill. Passing that same URI to `skills/get` gives Helena's host the skill's metadata and digests (SHA-256 hashes of its files). With those, a skill that never appeared in a listing can still be verified and content-bound, meaning approval is tied to the entry's `resources` set.